**Sharing a Claude Code transcript on Bedrock, Agent Platform, Foundry, or a gateway**

Agreeing to share a session transcript does not send anything over the network when Claude Code runs on Amazon Bedrock, Google Cloud's Agent Platform, or Microsoft Foundry, or in a signed-in Claude apps gateway session. Answering **Yes** to "Can Anthropic look at your session transcript to help us improve Claude Code?" saves the transcript, any subagent transcripts, and the session log locally. The data stays on the computer until the user forwards it, and the archive is found under `~/.claude/feedback-bundles/`.